After adopting tool search for his customer-order agent, Tomás marked all 40 tools with `"defer_loading": True`, the setting that tells Claude to look a tool up instead of reading its definition in every request. Now Claude has to look up even the order-status tool, which it needs for nearly every question.

Tool search trades a little speed for fewer tokens, because Claude has to look a tool up before it can use the tool. That trade is worthwhile for tools that are needed occasionally. It is a poor one for tools that Claude uses in almost every request, so those tools should not have `defer_loading`.

The suggested practice is to keep the 3 to 5 most-used tools loaded. Tomás removes `defer_loading` from order status, customer lookup and shipment tracking, and keeps it on the other 37 tools.